An engineering manager whose team contributes to anthropics/claude-code-action wanted a short answer for a team meeting: what can happen to someone who breaks the project's rules of behavior?

The Code of Conduct for Anthropic's Claude Code Action answers with its Community Impact Guidelines, which community leaders follow in determining the consequences for any action they deem a violation. There are four numbered levels: 1. Correction, 2. Warning, 3. Temporary Ban and 4. Permanent Ban. Each level is written in two parts, a "Community Impact" that describes the kind of behavior and a "Consequence" that describes the response. At the first level the consequence is a private, written warning. At the fourth it is a permanent ban from any sort of public interaction within the community.